The Zoom plugin is a partner-built Claude plugin kept in Anthropic's knowledge-work-plugins GitHub repository, and it helps with planning, building and debugging Zoom integrations. Its virtual-agent skill contains a web troubleshooting page titled "Web Common Issues." That page covers four problems: `window.zoomCampaignSdk` being undefined, CSP (Content Security Policy) blocking the SDK, a campaign not triggering, and third-party link behavior. Each problem comes with two short recommendations. The file is located at this path in the repository:

```
partner-built/zoom-plugin/skills/virtual-agent/web/troubleshooting/common-issues.md
```